Each time Femi fixes a bug in his Python MCP server for a bike-rental shop, he launches the whole assistant app and chats with it until the fixed tool happens to get called. A one-line change costs him several minutes.

The MCP Inspector, built into the Python MCP SDK, offers a shorter loop of four steps. Femi first makes the change to his server code. He then restarts the inspector, which is started from an activated Python environment with:

```bash
mcp dev mcp_server.py
```

Next he tests the tool immediately, by selecting it in the Tools section, filling in its form and clicking "Execute Tool" ("Run Tool" in version 1). Finally he verifies the results, which include the success status and any returned data. The inspector's history of tool calls makes it easy to repeat previous operations.